**Q: Our security reviewer wants the exact IAM actions Anthropic gets before we deploy anything for Enterprise Frontier Safeguards storage on S3. Do I have to request a policy document?**

You can read the policies in the setup file itself. Enterprise Frontier Safeguards (EFS) is in beta, and its customer-owned storage keeps a workspace's Sealed Safety Data in a bucket in your own cloud account. When you set up an Amazon S3 bucket, the **Create in AWS** step in the Claude Console gives you a CloudFormation template or a Terraform file. It spells out the full policy for each role, including every action and every condition. Review it before you run it, and hand the same file to your reviewer.